**Bridging opening to closing cost basis in TRES Finance**

Tracing how cost basis moves from its opening figure to its closing figure takes acquisitions, disposals and fees in both token (T) and fiat ($) terms, along with realized and unrealized gains in fiat. TRES Finance places these beside Open/Close Cost Basis ($), Open/Close Inventory (T) and Check columns in a 29-column raw_data tab, accompanied by Summary and Inventory Reconciliation tabs. In the catalog of the tres-report-advisor skill for Claude Code, this three-tab export from the Cost Basis Reports category is Cost Basis Roll Forward, whose API type is `COST_BASIS_ROLL_FORWARD`.